**From API task to Postman plugin component**

Different API tasks map to different parts of the Postman plugin in the Claude marketplace. Judging how well AI agents can use an API falls to `ai-readiness`, and finding an API falls to `api-discovery`. Generating or publishing docs belongs to `api-documentation`, while changing how an HTTP API behaves belongs to `api-engineer`. Standing in for an API that isn't built yet is covered by `api-mocking`, and recurring checks by `api-monitoring`. One further piece runs at the moment a session begins, and its name is `SessionStart`.